**How to set default and group access for a Claude organization plugin**

An organization plugin has one org-wide installation preference (Installed by default, Available to install, Required or Not available). On Claude Enterprise plans, admins can also override that preference for particular groups. This guide covers both steps.

*Set the org-wide preference (Team and Enterprise plans)*

1. Go to Organization settings > Plugins & skills and open the "Inventory" tab.
2. Click the menu button at the end of the plugin's row.
3. Click "Default access" and pick an option under Install.

Members see the change at their next session or plugin refresh.

*Add a group override (Enterprise plans only)*

You need to be an Owner or hold a custom role that includes managing the organization's libraries.

1. On the same "Inventory" tab, open the plugin's row menu.
2. Click "Group access…".
3. Next to Install targeting, click "Add groups."
4. Select the group and choose a preference for it.

The picker lists manually created groups alongside SCIM-provisioned groups from your identity provider, and the two kinds behave identically.

*How the settings combine*

Until you add an override, every group inherits the org-wide preference. An override replaces that preference for members of the group. Claude resolves access by looking first at the group setting, then at the org-wide setting, then at the marketplace default.

As an example, set the org-wide preference to "Not available," give Engineering "Installed by default" and give Legal "Available to install." Engineering members receive the plugin automatically, Legal members can install it on their own, and it stays hidden from everyone else.